Detecting that an agent has gone idle takes a different string depending on where the notification arrives. Over a webhook from Claude Managed Agents (beta), the type to match is `session.status_idled`. Over the session event stream, it is `session.status_idle`. The mismatch exists because webhooks have their own event types, some named differently from stream types. Stream types such as `agent.message` join a domain and an action with a dot, a convention written as `{domain}.{action}`.